**`claude plugin list` says enabled, but a different copy is running**

An enabled row in `claude plugin list` doesn't prove that the marketplace copy of a plugin loaded, since the row mirrors your settings. To check, start Claude Code with `--debug` and search the log in `~/.claude/debug/` for `Plugin "<name>" from --plugin-dir overrides installed version`, the sole record of the swap. In terminal sessions the silent override comes from an enabled, same-named plugin supplied by `--plugin-dir`, `--plugin-url`, or `CLAUDE_CODE_PLUGIN_DIRS`. It doesn't happen if the id is locked in managed settings `enabledPlugins`.